Sofia, a data analyst scripting in Python, has collected her colleague's choices into a dictionary and now needs to pass them to Claude. In this prototype she also wants every other tool call that reaches her code to go ahead unmodified.

The Python Claude Agent SDK handles both cases in a `can_use_tool(tool_name, input_data, context)` callback that returns `PermissionResultAllow`, imported from `claude_agent_sdk.types`. For `AskUserQuestion`, Claude's clarifying-question tool, `updated_input` carries the original questions and the answers. For other tools, passing `input_data` itself approves the call unchanged.

```python
from claude_agent_sdk.types import PermissionResultAllow


async def can_use_tool(tool_name: str, input_data: dict, context):
    if tool_name == "AskUserQuestion":
        answers = collect_answers(input_data)  # Sofia's own function
        return PermissionResultAllow(
            updated_input={
                "questions": input_data.get("questions", []),
                "answers": answers,
            }
        )
    return PermissionResultAllow(updated_input=input_data)
```

Her `answers` dictionary maps each question's text to the selected label.